**How can I prove that the OAuth token request really travels through our MCP tunnel now? I've rerouted it in Claude Enterprise and want more than "seems to work."**

Watch the log of the tunnel's proxy while someone signs in. You're confirming two things there: the token request arrives, and the authorization server answers it. Seeing only the first isn't the full confirmation.

This check is the final step after you've routed the authorization server through the tunnel and, with an Owner, put that route's tunnel hostname in **Token endpoint** and any **Registration endpoint** of the Tunnel OAuth configuration. A successful browser sign-in isn't proof, since it can succeed while Claude can't reach the token endpoint. Members have to connect again after the change.